A firewall administrator has allowed the agency's Claude for Government host and asks whether any Microsoft address also belongs on the allowlist before the Claude pane goes live in Office.

One does. At startup, the pane of Claude for Microsoft 365 (an Office add-in in early access in Claude for Government) loads Microsoft's `office.js` library, and devices must reach the host that serves it. The host depends on the `?officecdn=` parameter added when the add-in's manifest, its XML install file, was downloaded:

- no `?officecdn=` parameter: `appsforoffice.microsoft.com`
- `?officecdn=gcc`: `appsforoffice.gcc.cdn.office.net`
- `?officecdn=gcch`: `appsforoffice.gcch.cdn.office.net`
- `?officecdn=dod`: `appsforoffice.dod.cdn.office.net`

He asks the Microsoft 365 administrator which address was used for the download. If it ended in `?officecdn=gcch`, for example, he opens access from users' devices to `appsforoffice.gcch.cdn.office.net`.